**Code review: a validation script that trusts the HTTP status**

A colleague submitted this shell check for an external key, using the Validate External Key endpoint in the Claude API's beta organization API:

```bash
code=$(curl -s -o /dev/null -w '%{http_code}' \
    https://api.anthropic.com/v1/organizations/external_keys/$EXTERNAL_KEY_ID/validate \
    -X POST \
    -H 'Content-Length: 0' \
    -H 'anthropic-version: 2026-10-21' \
    -H "Authorization: Bearer $ANTHROPIC_API_KEY")
[ "$code" = "200" ] && echo "key ok"
```

The request itself is correct: an empty-body POST with a bearer API key. The bug is in the last line. A failed validation can still be returned with HTTP 200, for example:

```json
{
  "error": "error",
  "status": "failure",
  "type": "external_key_validation"
}
```

The script would print "key ok" for this response. What decides the result is the body's `status` field, which is `"success"` when Anthropic's encrypt/decrypt roundtrip against the KMS key succeeded and `"failure"` when it failed or timed out. Discarding the body with `-o /dev/null` also loses the `error` field, a string with the error message on failure and null in every other case.

Suggested change:

```bash
body=$(curl -s https://api.anthropic.com/v1/organizations/external_keys/$EXTERNAL_KEY_ID/validate \
    -X POST \
    -H 'Content-Length: 0' \
    -H 'anthropic-version: 2026-10-21' \
    -H "Authorization: Bearer $ANTHROPIC_API_KEY")
if [ "$(echo "$body" | jq -r '.status')" = "success" ]; then
  echo "key ok"
else
  echo "$body"
fi
```

The revised version passes only on an explicit `"success"` and prints the whole response otherwise.